**Three views of fair value**

Intrinsic value, current market valuation and M&A value are three different readings of what a company is worth. The first comes from discounted cash flow analysis of fundamentals, the second from trading comparables, and the third from precedent transactions, which also indicate the control premium. Combining all three is described as a robust framework for fair value, with the key being an understanding of each method's assumptions and a well-reasoned range spanning multiple scenarios and methodologies. That is the closing position of the initiating-coverage skill's valuation-methodologies reference, in the equity-research plugin of Anthropic's anthropics/financial-services repository.